# Troubleshooting: unexpected folder names during a Claude for M365 swap or undo on Windows

Administrators swap an earlier Claude for M365 store into Office's `Default\IndexedDB` folder when a Microsoft 365 update leaves the add-in with empty storage. The swap marks the displaced folders with `.bak`, and the undo reverses it. Work only with every Office app closed.

**Starting a swap, you find a name ending in `.bak`.**
Those folders were left by an earlier swap. Stop, and leave everything as it is: no renames, no copies.

**Starting an undo, you find no renamed store.**
The undo needs `https_pivot.claude.ai_0.indexeddb.leveldb.bak` or `https_pivot.claude.ai_0.bak`. With neither present, stop and don't move or rename anything.

**A folder won't move during the undo.**
All folders that start with `https_pivot.claude.ai_0` and lack the `.bak` ending must go to a new folder on the same drive, outside the Office folder. That includes folders that appeared during the swap. Repeat the move, and don't proceed until none remains.

**Removing `.bak` fails.**
Try the rename again, and move no more folders. No Office app should be opened until no name ends in `.bak`.

**After the undo, the user wants the moved store again.**
Check what was moved. A `.leveldb` folder can go back: treat it, plus any moved `.blob` folder, as the earlier store and run the entire restore procedure again, from the backup onward. Don't assume the old path is still valid, since Office can switch folders after an update.

**A moved folder is named exactly `https_pivot.claude.ai_0`.**
This is a store in the newer format. The restore steps can't restore it, and you should not copy it in.